`platform.claude.com/keys/workload-identity` is the Claude Console's Workload identity page, the starting point for adding Idira Secure Workload Access (SWA) as a provider. Click **Connect workload**, select **New provider**, then choose **Custom OIDC**. The wizard creates the federation issuer, federation rule and service account, so your account needs permission to create all three. It finishes by showing a test snippet containing the IDs your workload needs.